On-demand compaction (Claude API beta header `compact-2026-09-04`) leaves cleanup to the application: its summary block goes at the front of `messages`, and the developer's code deletes the messages that were summarized. Threshold compaction reverses both points. There the block comes after the messages it covers, and the API discards those messages on its own. History-handling code written for one kind therefore follows the wrong rules for the other.